The artifact left at the end of a Claude Managed Agents (beta) session can be newer than the last version that the grader scored. This can happen when an outcome, a task graded against a rubric, uses up its allowed iterations. Grading stops at that point, yet the agent may run one final revision before the session turns `idle`, with no grader cycle to follow. The `span.outcome_evaluation_end` event signals this case with the `result` value `max_iterations_reached`.